# Troubleshooting: a key press doesn't trigger a button in a Claude Code mod

**Symptom:** a mod (a Claude Code plugin that draws a pane or the band above the prompt) shows a `Button`, but pressing its key does nothing. Check these causes in order.

**The pane or band lacks keyboard focus.** Keys reach a mod's callbacks only while its pane or band is focused, apart from a digit hotkey on the band or an `action` binding. Press Ctrl+X then Tab, or click the pane (the terminal accepts that click only in fullscreen rendering).

**`focus: true` was not granted.** A mod can open its pane with `focus: true` from a command or a press, but Claude Code grants it only if the prompt is empty and nothing else is focused. A pane opened while the user types never captures the typing.

**A text field has the focus.** An `Input` receives every printable key, hotkeys included. Press Tab to move to the next control, then use the hotkey, or tab to the button and press Enter.

**The label was mistaken for a hotkey.** A button with `label: 'x'` ignores the letter x. The user has to tab to it and press Enter, unless the mod adds a `hotkey` prop holding one digit or one lowercase letter, such as `hotkey: 'a'`. The `✕` on the pane's top border is also not a mod button; it is Claude Code's close mark.

**The app is the VS Code extension.** Buttons there have no working hotkeys. Click the button or press Enter on it.

**The band is collapsed.** In the terminal, a dim row like `▸ plugin panel hidden · ctrl+x ctrl+a or click to show` means nothing can press the band's buttons and Ctrl+X then Tab skips it. Expand it with the keys named in the row, or click the row in fullscreen rendering.